# Design note: the Postgres store behind Claude apps gateway on Cloud Run

Claude apps gateway keeps session state in a store, which in the Google Cloud example is a Cloud SQL for PostgreSQL instance with no public IP. The example is a working configuration to adapt, not a supported production deployment. Four design points govern how the gateway uses this database.

**Network path.** The Cloud Run service connects to the private IP through Direct VPC egress, configured with `--network`, `--subnet` and `--vpc-egress=private-ranges-only`. Traffic for `accounts.google.com` and for Google Cloud's Agent Platform endpoints leaves for the internet directly and never crosses the VPC. Cloud NAT is therefore absent from the design.

**Credentials.** The connection URL is kept in Secret Manager as `gateway-postgres-url`. Three other secrets sit beside it: `gateway-config` with the entire `gateway.yaml`, `gateway-oidc-client-secret` taken from the OAuth client in Google Cloud Console, and `gateway-jwt-secret`, generated by `openssl rand -base64 32`. To read them, the `claude-gateway` service account holds `roles/secretmanager.secretAccessor`.

**Connection budget.** `store.max_connections` caps the Postgres connections per gateway instance, with a default of five. The example scales to `--max-instances=8`. That ceiling has to be checked against whatever connections remain available to the gateway on the database, and the count must include the additional instances that start during a rolling update.

**Failover.** An optional setting in `gateway.yaml` lets the gateway continue to pass its readiness probe through a Cloud SQL failover. The example ships it commented out, with a value of `300`:

```yaml
store:
  postgres_url: ${GATEWAY_POSTGRES_URL}
  # readiness_grace_seconds: 300
```